**`<is_correct>` is a binary verdict**

The `<is_correct>` tag returned by the judge in the Claude Cookbook guide to retrieval augmented generation (July 2, 2024) carries only `true` or `false`. In the recorded end-to-end evaluation, Claude 3.5 Sonnet judged each Generated Answer against a reference Correct Answer and gave no partial credit. An answer about Claude for Sheets matched one of the reference's two key advantages and missed the other, so the judge called it partially correct yet failed it:

```xml
<content>
<explanation>The generated answer is partially correct but misses a key element from the correct answer. ...</explanation>
<is_correct>false</is_correct>
</content>
```